**Custom authorization replaces the `roles` check**

An authorization service of your own, used in place of the built-in `admin`, `developer`, and `user` roles, changes how a self-hosted Claude Managed Agents server treats its issuer entries: the server doesn't read `roles`. This matters with identity providers that other organizations share, such as Google or GitHub Actions, where `roles` would otherwise be the one barrier against outsiders. In that setup the service has to refuse them itself.